A prefix on the model string shows which platform a configuration targets. `global.anthropic.claude-opus-5-5` belongs to Amazon Bedrock (bedrock-runtime), and `anthropic.claude-opus-5-5` belongs to Amazon Bedrock. With no prefix, `claude-opus-5-5` serves Claude Platform on AWS, Microsoft Foundry, the Claude API, and both the Anthropic managed and Google managed versions of Claude Models on Google Cloud. All three strings identify the same legacy model, Claude Opus 5.5.